Anika, who runs the help line for a university admissions office, wants the times when the line is shut recorded in Zoom, and later needs to correct or drop that record from a script.

The Zoom Contact Center API handles this with closure sets, under its Operating Hours tag. The Zoom plugin's inventory in Anthropic's knowledge-work-plugins repository lists these calls:

```
GET    /contact_center/closures                  listClosures
POST   /contact_center/closures                  closuresSetCreate
GET    /contact_center/closures/{closureSetId}   getAClosureSet
PATCH  /contact_center/closures/{closureSetId}   closureSetUpdate
DELETE /contact_center/closures/{closureSetId}   closureSetDelete
```

POST on the collection creates a closure set and GET lists closures; the path with `{closureSetId}` reads, updates or deletes one set. The create ID is spelled `closuresSetCreate`, plural, unlike `closureSetUpdate` and `closureSetDelete`.